# Questions and answers: allowing and preventing tool use in the Claude API

**My application needs recent information. Is there a tool for that?**

Yes. The web search tool lets Claude access up-to-date information from the web. It has been part of the Claude API since May 7, 2025.

**How do I prevent tool calls on a particular request?**

The Messages API has a `tool_choice` parameter, and its `none` option stops Claude from calling any tools. Anthropic added the option on February 27, 2025. A research assistant might allow searching while it gathers material, then select `none` for the request that writes up the findings.

**My conversation history contains earlier tool activity. Must I still send `tools`?**

No. Since February 27, 2025, a Messages API request can include `tool_use` and `tool_result` blocks, which record tool calls and their results, without providing any `tools`.

**Did anything in early 2025 address the efficiency of tool use?**

A token-efficient tool use implementation was released on February 24, 2025. It improved overall performance when using tools with Claude.

**Which model launched alongside that change?**

Claude Sonnet 3.7 launched the same day. It offered two ways to think within one model: near-instant responses, or extended thinking shown step by step.

**Was image analysis part of that release?**

For Claude Haiku 3.5 it was. Vision support was added to that model on February 24, 2025, enabling it to analyze images.

**In what order did these capabilities appear?**

Claude Sonnet 3.7, vision for Claude Haiku 3.5 and token-efficient tool use came on February 24, 2025. The `none` option and the relaxed `tools` requirement followed three days later, and the web search tool arrived on May 7.